**Q: A colleague said the Krisp plugin for Claude only deals with meetings I haven't had yet, like a calendar reminder. Is that right?**

No, that description misses its stated purpose. According to Krisp's listing in the Claude Marketplace, the plugin links your meeting history to AI tools, with the aim of making three things easy to find and use: past decisions, action items and conversation context. The listing's own sentence is "Connect your meeting history to AI tools so past decisions, action items, and conversation context are easy to find and use." Krisp does include a tool named `list_upcoming_meetings`, but the listing's description centers on what was already decided, assigned and discussed.